Worried about losing something they already have, the incident-response team at a payments processor has delayed a request for weeks. Their internal log-analysis tool on Claude Platform runs in an organization enrolled in Anthropic's Cyber Verification Program, and they fear that adding a second program means leaving the first.

That pairing is allowed: Enterprise Frontier Safeguards (EFS, in beta) can be combined with the Cyber Verification Program. The concern is fair for other enrollments, because some Anthropic access programs can't be combined with EFS. The step to take is to tell the company's Anthropic account team, or Anthropic support, which programs its organizations use. Doing this before applying matters, since the Verification Portal can accept an application from an organization that turns out to be unable to use EFS.